In the codebase of a structural-load calculator for deck builders, one Python SDK call gives Claude Sonnet 4.6 a fixed token allowance for working through the math:

```python
client.messages.create(
    model="claude-sonnet-4-6",
    max_tokens=16000,
    thinking={"type": "enabled", "budget_tokens": 10000},
    messages=[{"role": "user", "content": "..."}],
)
```

The maintainer wants the equivalent call for Claude Sonnet 5.6, which answers a thinking budget with a 400 error. Three things change. The model ID becomes `claude-sonnet-5-6`, the thinking type becomes `adaptive` with no budget, and a new `output_config` argument carries the effort level, the parameter that controls how much the model thinks:

```python
client.messages.create(
    model="claude-sonnet-5-6",
    max_tokens=16000,
    thinking={"type": "adaptive"},
    output_config={"effort": "medium"},
    messages=[{"role": "user", "content": "..."}],
)
```

Besides `"medium"`, effort accepts `"max"`, `"xhigh"`, `"high"` and `"low"`. Since no level corresponds exactly to 10,000 tokens, the maintainer tries two or three, starting from `medium`.